**Q: Web fetch on Claude: HIPAA eligible, yes or no?**

No. Claude's web fetch tool, which retrieves webpages and PDF documents, is not HIPAA eligible.

The status is easy to confuse with zero data retention (ZDR), where the answer differs. Web fetch is ZDR eligible, subject to conditions: restrictions apply to Covered Models, and `web_fetch_20260209` and later versions are not eligible for Legacy ZDR or EFS ZDR by default because they use dynamic filtering (Claude running code to filter fetched content). The two statuses are separate, so ZDR eligibility says nothing in favor of HIPAA eligibility. Setting `"allowed_callers": ["direct"]` turns off dynamic filtering, which concerns the ZDR exception. The HIPAA status is simply "not eligible," with no listed exception.